Before budgeting for quicker Claude output, ask two questions about the workload: does it go through the Batch API, and does it run under a Priority Tier commitment? A yes to either question rules out the option, because the feature that raises output tokens per second by up to 2.5x is unavailable in both cases. That feature is fast mode, which Messages API callers request with `speed: "fast"`.